Adjusting how Claude behaves in a particular Slack channel is a find-then-change job. Look the channel up by its Slack workspace ID and Slack channel ID, and keep the `slch_` ID that comes back. Then send that ID along with just the settings that should differ. In the Python SDK for the Claude Tag API (beta, Claude Enterprise organizations only), the methods are `slack_channels.list` and `slack_channels.update`:

```python
client = anthropic.Anthropic()

page = client.beta.organization.claude_tag.slack_channels.list(
    slack_workspace_id="T01ABCD2EFG",
    slack_channel_id="C05HJKL6MNP",
)

for channel in page.data:
    client.beta.organization.claude_tag.slack_channels.update(
        channel.id,
        settings={"instructions": None},
    )
```